Retiring an agent in Claude Managed Agents is a one-way decision. A developer who looks for a way to delete the agent finds none, and one who retires it by accident finds no way to bring it back. If the agent served production traffic, new sessions can no longer be started on it, so routine housekeeping must leave production agents alone. The only end-of-life operation is archive, called with `POST /v1/agents/{id}/archive`, and it has no unarchive counterpart.